**We run self-hosted Claude Managed Agents on Azure, and our model gateway has an Entra app registration. I assumed I'd have to build the whole `oauth_exchange` flow. Do I?**

No, there's a dedicated option. `inference.credentials.supplier` (`CMA_INFERENCE__CREDENTIALS__SUPPLIER`) tells the server where the model gateway's credential comes from, and the value `azure` means Microsoft Entra ID tokens issued to the server's own Azure identity. It also needs `inference.credentials.azure.scope`.

The other two values cover different setups: `env` means one long-lived key, and `oauth_exchange` means short-lived tokens.

The supplier has no default and is required whenever `inference.provider` is `gateway`, which is the only provider that it applies to.

```yaml
inference:
  provider: gateway
  credentials:
    supplier: azure
```